**How detailed should failure messages be when a page won't load for Claude's browser tool?**

Detailed enough to act on. In the browser use tool (`browser_toolset_20260801` on the Claude API), the text of an `is_error: true` result goes to the model. On the models that support the toolset, such as `claude-sonnet-5` or `claude-opus-5-5`, Claude reads that text and adapts. Compare two messages from an executor, the code in your application that carries out the browser calls:

```text
Error: navigation failed
```

```text
Error: Navigation to https://example.com/status timed out after 30 seconds. The page may be unavailable.
```

The first leaves Claude with nothing to work from. The second names the URL, the kind of failure, the wait time and a likely cause, so Claude has something concrete to respond to.